Halfway through building a brewery's batch-planning assistant, a developer has defined the agent and wants to start talking to it. She can't tell what else must exist first, or where the back-and-forth with the head brewer will be kept.

In Claude Managed Agents (beta), the conversation lives in a session: one instance of an agent inside an environment. The session maintains conversation history across multiple interactions, so the brewer's later questions build on earlier ones. It refers to two other resources by ID, and both are created separately beforehand. She has the agent, so the missing piece is the environment. With both in hand, the Python SDK call takes the IDs as `agent` and `environment_id`:

```python
session = client.beta.sessions.create(
    agent=agent.id,
    environment_id=environment.id,
)
```

Both IDs are required. After this call, sending a user event starts the work.